**Start simple, or start with the technical tool?**

An HR lead planning AI onboarding for non-technical staff was told to begin everyone on a chat interface and save anything harder for later. PwC partner Ussama Baggili argues against that sequence in Anthropic's customer Q&A. He described the common position as starting with chat and then "graduating" to Claude Code because it seems too complicated to use right away, and he called that thinking very limited. In his view, beginning with Claude Code is a more optimal and natural path for continued progress into more technical work. This is Baggili's opinion from his experience at PwC, where, the Q&A says, business users are put on Claude Code from day one.